**Turning Mermaid, a specification or an SVG into a Lucid diagram**

When the starting material is an SVG vector image, Claude can convert it to a diagram with `lucid_convert_svg_to_diagram`. Mermaid diagram text has its own route, `lucid_create_diagram_from_mermaid`, and a specification can be turned into a diagram with `lucid_create_diagram_from_specification`. These three tools belong to the Lucid connector, the Claude marketplace integration that generates Lucidchart diagrams from a conversation.